**Q: Using the Python tool runner, I want my search results cached. How do I tag them without the unedited version being added too?**

Fetch the results inside the loop, edit them, and append them yourself. On the Claude API Python SDK's beta tool runner (created with `client.beta.messages.tool_runner`), `generate_tool_call_response()` gives you a dict shaped like `{"role": "user", "content": [...]}`.

```python
for message in runner:
    tool_response = None
    if message.stop_reason == "tool_use":
        tool_response = runner.generate_tool_call_response()

    if tool_response is not None:
        for block in tool_response["content"]:
            if block["type"] == "tool_result":
                block["cache_control"] = {"type": "ephemeral"}

        runner.append_messages(message, tool_response)
```

Setting `cache_control` enables prompt caching on that tool result. The last call matters: handing `append_messages()` the assistant message together with your edited response stops the runner from auto-appending the original.